A real-estate listings company writes property descriptions with Claude Models on Google Cloud (Anthropic managed). A new hire reads about registering Google as a token issuer with Anthropic and opens a ticket to do it, worried that the team skipped a required step.

The ticket can be closed. The setup that the new hire found is Workload Identity Federation (WIF) for Google Cloud. In it, a workload on Cloud Run, Cloud Functions, App Engine, Compute Engine or GKE exchanges a Google-signed identity token for a short-lived Claude API access token. It involves a federation issuer, a federation rule and an Anthropic service account.

Users of Claude Models on Google Cloud (Anthropic managed) do not need that setup. They authenticate with Google Cloud credentials instead. The listings service should therefore use its Google Cloud credentials, and nobody has to register `https://accounts.google.com` with Anthropic for it.